**Briefing: warnings for teams shipping Zoom's Device Authorization Flow**

Zoom's Device Authorization Flow lets an app on a browserless device, such as a smart TV, obtain tokens after a user enters a short code on a phone or computer. The device first gets a device code from Zoom's `/devicecode` endpoint and then polls, meaning it repeats a token request until the user has approved. The OAuth flows guide in the partner-built Zoom plugin attaches several warnings to this flow, three of which are covered here.

**Configuration comes first.** The flow has to be enabled in the app's settings, and the feature flag that does so is called "Use App on Device".

**Zoom sets the polling pace.** The `/devicecode` response includes an `interval`, which is usually 5 seconds, and the device must respect whatever value it receives. Units need attention: `interval` is expressed in seconds, so the plugin's JavaScript example converts it to milliseconds before scheduling polls.

```javascript
const pollInterval = interval * 1000; // Convert to milliseconds
```

**The window is 15 minutes.** A device code expires after that time, so the user must complete authorization quickly. Once the code has lapsed, the token endpoint answers polls with `expired_token`, and the whole flow has to be restarted. The plugin's example schedules no further poll in that case and rejects its promise with a message:

```javascript
reject(new Error('Device code expired. Please restart authorization.'));
```